The Mixpanel connector is an integration listed in the Claude marketplace on claude.com. It lets users analyze, query and manage their Mixpanel data directly in Claude. Its listing carries the tagline "Analyze, query, and manage your Mixpanel data" and offers an "Add to Claude" button for connecting it.